Reusing a prompt prefix across Claude Messages API calls is something a developer has to ask for, because prompt caching in that API works by opting in. There are two places to make the request. A single setting at the top level of the request body gives automatic caching, while settings placed on specific content blocks give fine-grained control over what is cached. Both use the same field, `cache_control`. The top-level version in a JSON request body looks like this:

```json
"cache_control": {"type": "ephemeral"}
```